**My CLAUDE.md has become enormous, and half of it only matters for certain files. Can Claude Code load those parts only when they're needed?**

It can, using rules. Rules are modular instruction files that you place in `.claude/rules/`, and Claude Code loads them alongside CLAUDE.md, so you can split one large file into several focused ones. To make a rule conditional, scope it by path: add a `paths:` field in the rule's YAML frontmatter, the settings block between two `---` lines at the very top of the file. A path-scoped rule loads on demand, only for files that match, which keeps your context lean. The instructions that matter for just some files are the ones to move into rules like that.